**We write a paragraph describing the outcome of every mouse and keyboard action before replying to Claude. Feels wasteful. How little can we send?**

For most actions, two letters will do. With Claude's computer use toolset (`computer_toolset_20260801`), the content of a `tool_result` depends on which member tool, or individual action, was called:

- `screenshot` and `zoom` need an image.
- `cursor_position` returns the coordinates as text.
- The remaining members, including `left_click` and `type`, need only a short text acknowledgment.

A successful click or typing action can be answered with this `content`:

```json
[{"type": "text", "text": "OK"}]
```

The brief form is for actions that worked. An action that fails gets `is_error: true` and a text description of what went wrong. Every member result, long or short, also carries `"toolset_name": "computer"`.